A notes app for Zoom Contact Center agents has to react at two moments: when the agent's selected engagement changes, and when an engagement finishes. At the first moment it swaps its UI state over to the newly selected engagement, on `onEngagementContextChange`. At the second, signalled by `onEngagementStatusChange` with `end`, it either finalizes the engagement draft or clears it. Both reactions come from the agent notes app scenario in the partner-built Zoom plugin in Anthropic's knowledge-work-plugins repository.